**Repository skills and MCP config missing in a project thread on a self-hosted runner**

*I committed a skill and an `.mcp.json` to my repo. When I open a thread in a project on our self-hosted environment, neither shows up. Is the thread starting in the wrong folder?*

The starting folder makes no difference here. For a thread in a project, in Claude Code self-hosted environments (public beta on Team and Enterprise plans), no repository's `.mcp.json` or skills load, and no repository's `.claude/settings.json` takes effect as project settings, wherever the thread starts.

To make a skill available to project threads, add it to your runner image. The skills in the image's `~/.claude/` are part of the user-level baseline that the runner seeds into sessions. Each repository's `CLAUDE.md` does still load.